**Q: PDF-heavy research assistant here. My plan: send full documents up front, then swap in shorter versions once Claude has read them. Any catch with Claude Fable 5.1?**

Swapping is an edit, and Claude Fable 5.1 has preserved thinking, where the Claude API checks each `thinking` block against the conversation that preceded it. Replacing a document invalidates the reasoning after that point. Do the sizing at ingestion: truncate tool output, downscale images and count tokens before the first request that carries the content, then leave it untouched for the rest of the conversation. If you need to reclaim room later, use server-side context editing (tool-result clearing or thinking clearing) or server-side compaction. Neither counts as an edit, since the check compares the conversation as you sent it.